Wait for the tool to finish, reply exactly once, and put no text or other content next to the references: those are the rules for answering a search over an application's own tools on the Claude Messages API. An early "still searching" reply with `status: "running"` isn't an option, even in a conversation on `claude-opus-5-6` where other custom tools use async tools freely. The restriction follows from the result's content. Any call answered with `tool_reference` blocks, custom tool search being the typical case, can't be an async call.